Is it possible to make the Claude Messages API compact after a set number of turns or tool calls? Threshold compaction, the beta feature that summarizes older context automatically, does not offer that. It reacts to the size of the input in tokens and to nothing else. A request therefore sends the beta header `compact-2026-01-12` and lists an edit like the following in `context_management.edits`:

```json
{"type": "compact_20260112", "trigger": {"type": "input_tokens", "value": 150000}}
```

The `value` may change, down to a minimum of 50,000, but the `trigger` object's `type` has to stay `input_tokens`.